Results to present, calculations to inspect and sources to check arrive as three separate but coordinated files. The .pptx presentation carries the market size figures, the .xlsx workbook shows every calculation along with the methodology, and the .md file gives a citation for each data point. This set is what Claude Cowork generates for a market sizing request, after Claude has researched the market and applied TAM/SAM/SOM, a framework that sizes a market at three levels.